**Troubleshooting skills and scheduled tasks in Claude for marketing work**

A skill is a saved set of steps that you run by typing `/` and its name. A scheduled task is work that Claude runs on a regular schedule. A connector gives Claude access to a tool such as HubSpot or Amplitude.

**I can't save my launch design process as a skill.**
Skills may be off for you. In that case, keep the first message you used to request the design and reuse it for later launches.

**I can't share my skill, or I can't publish it to everyone.**
Sharing is available on Team and Enterprise plans, unless skill sharing is off for your organization. Sharing with specific people and publishing to the whole organization are two separate options, and publishing works only if your admin allows it.

**A colleague I shared a skill with hasn't been able to run it.**
Ask whether they have turned it on. Every person who receives a shared skill turns it on before using it for the first time.

**I described a recurring report, but Claude offered no schedule.**
The usual path is to describe the task and its frequency, review Claude's proposal, and click **Schedule**. When no proposal appears, open **Scheduled**, click **New task**, and then click **Create with Claude**.

**A scheduled run is waiting, or it finished without using one of my tools.**
A connector tool may have needed your approval partway through. When that happens, the run may wait for your answer, or it may complete without that tool. Scheduled tasks have their own approval mode, and a new task may be set to act without asking, so open the task after creating it and check its mode.